**The `settings` input and environment variables**

The `settings` input of the Claude Code Base Action is how custom environment variables are passed to Claude Code in a GitHub Actions workflow. The value is JSON containing an `"env"` object, whose keys are variable names and whose values are strings in the README's example. That example defines `ENVIRONMENT`, `API_URL` and `DEBUG`:

```yaml
uses: anthropics/claude-code-base-action@beta
with:
  prompt: "Deploy to staging environment"
  settings: |
    {
      "env": {
        "ENVIRONMENT": "staging",
        "API_URL": "https://api-staging.example.com",
        "DEBUG": "true"
      }
    }
  claude_args: '--allowedTools "Bash(git:*),Read,Glob,Grep"'
  anthropic_api_key: ${{ secrets.ANTHROPIC_API_KEY }}
```